**Getting a structured engineering proposal in about 10 minutes**

An engineer who needs a design proposal with earlier attempts cited and trade-offs laid out can produce the draft in Claude Cowork. The workflow takes roughly 10 minutes and ends with a structured document in place of a blank page. Claude Academy teaches it in its Engineering category, under the title "Write the design doc or RFC."